`sent = len(history)` records how many messages a background compaction request (beta, Claude API) carries at the moment it is launched. Background compaction summarizes while the conversation continues, so the history list goes on growing. The request therefore gets a copy, and `sent` later tells the swap how many messages to take off the front. In Python, with `executor` as a `ThreadPoolExecutor` and `SYSTEM` as the system prompt:

```python
sent = len(history)
pending = executor.submit(
    client.beta.messages.create,
    model="claude-opus-5-6",
    max_tokens=16000,
    system=SYSTEM,
    betas=["compact-2026-09-04"],
    messages=history.copy(),
    compaction={"type": "summarize"},
)
```